**This server still has the old `docker-compose` binary from years ago. Will that do for the self-hosted Claude Managed Agents quickstart, and what else am I missing?**

No. The quickstart calls for the latest Docker Engine with the Compose plugin, which you invoke as `docker compose` with a space. The older hyphenated `docker-compose` isn't the one to use.

Beyond Docker, gather these:

- The release archive. Your Anthropic account team handles access to the download.
- A Claude API key, created in the Claude Console. The self-hosted server uses it for model calls.
- `openssl` and the `ant` CLI, both on the machine where Docker runs. `openssl` generates the secrets in `.env`, and `ant` is how you create an agent and chat with it.

The host also needs at least two CPUs, or `CMA_SANDBOX_CPUS` set to its CPU count, plus network access on first start.